# Common misreadings of Claude Desktop's December 2026 settings

Each claim below about Claude Desktop managed configuration is wrong, and the correction follows it.

**"Setting `supportsFastMode` once per model is enough."** Version 20.10192.0 (2026-12-29) added this field to `inferenceModels` entries to offer fast mode in Code. If several entries name the same Claude model, all of them need it.

**"`skipApprovalsEnabled` silences every prompt in Claude in Chrome."** The key, which arrived in v20.3155.1 (2026-12-24) at JSON path `workspace.skipApprovalsEnabled`, allows "Skip all approvals" mode, and v20.10192.0 made it cover Claude in Chrome in tasks. Claude keeps asking about websites there unless two conditions hold together: `autoModeEnabled` is `true`, and the model supports Auto mode.

**"In v20.3155.1, the `block` policy filtered a page's images."** That release limited `builtinBrowserDefaultDomainPolicy` under `block` to the sites Claude opens and the frames a page loads. Images, styles and scripts fell outside it.

**"`otlpContentCapture` keeps typed text out of ratings."** From v20.3155.1, any `otlpDesktopLogLevel` other than `off` also let people rate replies in the Claude tab, and each rating went to the organization's collector with what the person typed, regardless of `otlpContentCapture`.

**"`disableFeatureDiscovery` has no effect on first start."** In v20.10192.0, `true` began to also skip the first-start question about a new user's role, along with the guided setup that follows.